A nightly import job at a travel booking startup crashes on some rows of Claude Code usage data. It reads an email address from every row to match people to teams, and certain rows have none.

In the Claude Code Analytics API, the `actor` field says who performed the Claude Code actions, and that can be a user or an API key. Its `type` tells you which shape to expect. A `user_actor` carries `email_address`, used for people who authenticate through OAuth, which is the most common case. An `api_actor` carries `api_key_name`, used for those who authenticate with an API key. The job should check `type` before reading the identifier.

In Python, with `record` as one entry from the response's `data` array:

```python
actor = record["actor"]
if actor["type"] == "user_actor":
    name = actor["email_address"]
elif actor["type"] == "api_actor":
    name = actor["api_key_name"]
```